A maintenance-log summarizer for elevator contractors needs its server to do three chores: register each contractor as a customer, check whether that contractor is still connected, and disconnect the ones who leave. The developer wonders whether chores like these call for administrator-level rights.

They don't. In Linked billing, a Claude Platform beta where customers pay for Claude usage through their own Claude organization, the back end acts as the app's operator service account and authenticates through that account's federation rule. The rule's default scope is `workspace:developer`. That scope is what the back end needs to create user profiles, check whether customers are linked, and unlink them.

When she creates the rule, she keeps the default as it is. She doesn't add `org:admin`, because that scope covers the whole Admin API.